A camper-van road-trip planner holds its chat with Claude as a list of plain strings and rebuilds the request from that list on every turn. That was enough until the developer enabled the option that condenses long histories.

With compaction on (a beta feature of the Claude API, header `compact-2026-01-12`), a reply can contain compaction blocks as well as text. In the Rust SDK, which is in beta, `message.text()` leaves those blocks behind, so a history made of strings loses them. Passing the entire reply to `add_message` keeps them:

```rust
let message = client.beta().messages().create(&params).await?;
println!("{}", message.text()); // for display only
params = params
    .add_message(message)
    .add_message(BetaMessageParam::user("Where do we stop next?"));
```

Here `params` is declared with `let mut` as the `MessageCreateParams` from `anthropic::types::beta::messages`, the module that also provides `BetaMessageParam`. A reply that is empty, refused or cut off in a tool call should not be added.